# Federation issuers and the Update Federation Issuer endpoint in the Claude API

A federation issuer in the Claude API is the record of an external OIDC identity provider (IdP) that an organization trusts for the RFC 7523 jwt-bearer grant. The API represents it as a `FederationIssuer` object. Its `issuer_url` has to match the `iss` claim of a JWT exactly.

An existing issuer is changed with the Update Federation Issuer endpoint:

`POST /v1/organizations/federation_issuers/{federation_issuer_id}`

The path parameter `federation_issuer_id` is the ID of the issuer to change. The update is partial and no body parameter is required, so a request carries only the settings that it means to change. Six body parameters exist, and each is optional and nullable: `check_jti`, `issuer_url`, `jwks`, `jwks_polling_disabled`, `max_jwt_lifetime_seconds` and `name`. The `anthropic-version` header is optional as well.

Authentication is stricter than the body rules. The caller needs an OAuth access token that has the `org:admin` scope. Such a token comes from running `ant auth login --scope org:admin` or from a workload identity federation rule. An Admin API key is not accepted by this endpoint.

A successful call returns the `FederationIssuer` object with HTTP 200. Its `type` is `"federation_issuer"`, and its fields fall into four groups:

- **Identity:** `id`, `name` and `issuer_url`.
- **Keys and token checks:** `jwks`, `check_jti` and `max_jwt_lifetime_seconds`.
- **Polling:** `jwks_polling_disabled_at` and a `poll_status` object holding `consecutive_failures`, `last_fetched_at` and `next_poll_at`.
- **History:** `created_at`, `updated_at` and `archived_at`, each paired with an actor ID (`created_by_actor_id`, `updated_by_actor_id`, `archived_by_actor_id`).